**Licensing in `uplifting-biomolecular-modeling`**

The kit code in Anthropic's `uplifting-biomolecular-modeling` release of accelerated builds uses the Apache-2.0 licence. Each upstream tool keeps its own licence, which is found in the kit's folder. Model weights are not part of the release. They come from their providers under the providers' own terms, and each kit's `STOCK.md` names those terms. The Binder Gauntlet guide advises checking each upstream licence as one would for the tool itself, and recording the builds used in the run notes.